Sailors get their morning weather briefing from an app that calls several Claude models, among them `claude-fable-5-1` and `claude-sonnet-5-6`. The developer is writing code for declined requests and wants to confirm that the recommended fixes cover each model in use.

Claude's troubleshooting guidance for refusals (declined requests) and fallback (retrying on another model) names twelve supported models:

- Fable: `claude-fable-5-2`, `claude-fable-5-1`, `claude-fable-5`
- Mythos: `claude-mythos-5-2`, `claude-mythos-5-1`, `claude-mythos-5`
- Opus: `claude-opus-5-6`, `claude-opus-5-5`, `claude-opus-5`
- Sonnet: `claude-sonnet-5-6`, `claude-sonnet-5-5`
- Haiku: `claude-haiku-5-5`

Both of the app's named models appear, and any others it calls through the Claude API can be compared with these exact IDs.